**Decision Guide: What to Check First When a SQL Query Fails**

This guide follows the `sql-queries` skill from the Data Analyst plugin, published in Anthropic's anthropics/knowledge-work-plugins repository. The plugin is designed primarily for Cowork, Anthropic's agentic desktop application, and also works in Claude Code.

**Which kind of failure is it?** The skill hands Claude six categories to sort a failed query into:

1. Syntax errors
2. Column not found
3. Type mismatches
4. Division by zero
5. Ambiguous columns
6. GROUP BY errors

The first and third categories are worked through below.

**Did the database report a syntax error?** Ask whether the query uses syntax that belongs to a different dialect, that is, another database system's variant of SQL. The skill gives two examples, and both turn on whether the target is BigQuery.

- If the query runs on BigQuery and contains `ILIKE`, that operator is the likely fault, since BigQuery does not offer it.
- If the query runs on any other system and contains `SAFE_DIVIDE`, that function is the likely fault, since only BigQuery has it.

**Did the database report a type mismatch?** Look for a comparison whose two sides have different types. The skill's fix is an explicit cast, which converts a value to a stated type. For a column that should be treated as a date, it gives these two example forms:

```sql
CAST(col AS DATE)
col::DATE
```

In both, `col` stands for the column being converted and `DATE` is the target type.